Out of the box, the Playwright Model Context Protocol (MCP) server, which gives Claude a browser in Claude Code, controls the copy of Chrome that your machine already has. If you would rather have it drive something else, such as Firefox, name that browser at the end of the startup command, following the package name:

```bash
claude mcp add playwright -- npx -y @playwright/mcp@latest --browser firefox
```

The flag that does this is `--browser`, followed by the browser's name.